The Files API has the largest request size limit on the first-party Claude API, and the Messages and Token Counting APIs share the smallest.

| Endpoint type | Maximum request size |
| --- | --- |
| Files API | 500 MB |
| Batch API | 256 MB |
| Messages API | 128 MB |
| Token Counting API | 128 MB |

The first-party API is what enforces these figures. For other platforms, the API overview covers the limits.